On race day, a sailing club's agent on Claude Mythos 5.2 takes course changes from the committee boat. Most go through, but one is rejected right after the agent calls a custom wind-sensor tool. Resending it with a chat message attached fails too.

The course changes are `system.message` events, which append system-level context in Claude Managed Agents. The model supports them, so timing is the issue. The session was idle with `stop_reason: requires_action`, meaning it was blocked on a `user.custom_tool_result` or a `user.tool_confirmation`. In that state, a `system.message` sent alone or with a `user.message` is rejected until the pending tool events are resolved.

It is accepted only when it trails a tool result event in the same request. The club can put the wind reading's result first in `events` and the course change after it. With async tools, a `system.message` can also follow a `user.message` in the same request.